To confirm that her nightly plugin sync actually ran, a developer at a robotics company looks for its traces in the Activity Feed, the Compliance API's record of events in a Claude Enterprise organization. The sync lists plugins, versions and marketplaces with a Compliance Access Key, yet most nights the feed shows nothing from it.

The silence is expected. Among the read calls of the Admin API's Plugins API, the feed can record just one kind: downloading a plugin's files from a member's personal marketplace. That event appears as `claude_plugin_archive_accessed`. Listing or retrieving plugins, versions and marketplaces isn't recorded, and neither is listing installation settings or shares. Her health check should rely on the sync's own log. Reading the feed takes a key with `read:compliance_activities` or `read:org_audit`, whereas the plugin reads take `read:compliance_org_data` with the Compliance API on.